Where does a seller link an Etsy shop when using a marketplace plugin for Etsy SEO, listing creation, keyword research and shop management? For MakeBox for Etsy, the plugin listed on claude.com, the answer is in MakeBox itself. Its listing states that "your Etsy shop is connected in MakeBox, never through this plugin."